GC AI uses Claude Sonnet as the primary model for its customer-facing legal workflows, chosen for its balance of performance, speed, and cost. Claude Opus is reserved for more complex reasoning tasks. Co-founder and CEO Cecilia Ziniti said, "Sonnet performed well on tasks that required clear explanations and structured reasoning," which she said made it easier to integrate into workflows where lawyers review the output, verify the reasoning, and refine the answer.